"Can't check this email's label" in Claude for Outlook means that Claude could not read the email's Microsoft Purview sensitivity label or could not load the organization's list of blocked labels. Select "Try again" and finish the Microsoft sign-in. If the screen says "This Outlook client doesn't support Microsoft Graph sign-in", update Outlook or use Outlook on the web. Otherwise, ask the admin to check Microsoft Graph consent. The message is part of sensitivity label blocking on Enterprise plans.